To have @Claude use a different set of repositories in just one Slack channel, an admin sets repos on that channel's agent scope, the overlay bound to the channel. Doing so fully overrides the parent: any repos set there replace the parent's whole list instead of adding to it. Keeping the parent's list requires leaving the field empty. The `config-guide` skill in Anthropic's claude-tag-troubleshoot plugin labels this behavior of the default GitHub repos field first-non-empty.